**If an admin key downloads a plugin from someone's personal marketplace, is that always logged?**

Not always. When a key uses Download Plugin Version Archive (Anthropic's Plugins API, Claude Enterprise only) on a plugin from a member's personal marketplace, the Compliance API activity feed can record it as a `claude_plugin_archive_accessed` event. The event identifies the key, the plugin, the version and the member. Recording happens only while activity events are captured for the plugin's organization, and even then a record is not guaranteed. The endpoint serves the files whether or not the download gets recorded, so a missing event does not prove that no download took place.